`could not fully check your permission rules` is a flag that Claude Code can attach to a PowerShell command, and a command carrying it is not auto-approved. When Claude Code shows a permission prompt for such a command, approve it if you trust the command. When Claude Code denies the command, ask Claude to reword it.